A graduate student has inherited her lab's analysis code and has one free afternoon to write guidance for her AI coding tool. She could document dozens of topics and wonders which ones an experienced maintainer actually reaches for most.

Brendan MacLean offers a reference point. He is the principal developer of Skyline, the MacCoss Lab's open source protein analysis software at the University of Washington, with 700,000+ lines of C#. He gives Claude Code domain knowledge through skills, an open format for giving agents capabilities and expertise. His most-used skills include three: a skyline-development skill, a version-control skill and a debugging skill. The first orients Claude to the project and its documentation, the second holds commit and PR conventions, and the third pushes toward root cause analysis before any fix. The student could draft equivalents of those three for her own codebase first.